**Empty `thinking` blocks and higher token counts after a Haiku upgrade**

Two surprises can follow a switch from Claude Haiku 4.5 to Claude Haiku 5.5. The first is a response that opens with `thinking` blocks containing no text, even though the request never asked for thinking. This happens because Claude Haiku 5.5 enables adaptive thinking by default and leaves out the thinking text. Setting `thinking.display` to `"summarized"` makes text appear. The second is a larger token count for unchanged text, which comes from the tokenizer that Claude Haiku 5.5 uses.